**No prepaid credits, an invoice from Anthropic**

Does your organization receive invoices from Anthropic for Claude API usage, without ever purchasing prepaid credits? If so, the rules for publishing and changing a Linked billing app treat you as a special case. Linked billing belongs to Claude Platform OAuth, a Beta Service whose endpoints, parameters and behavior can change and which might not be suitable for production use. The name for your payment arrangement is invoiced billing.